# Decision Guide: Proactive Replies or a Routine in Claude Tag?

Claude Tag can start on-call work without a person tagging it in two ways. Proactive replies, the Respond automatically setting, react to new posts in a channel. A routine is work that Claude runs on a schedule. The right one depends on what should trigger the work.

**Each new message is a paging alert that someone would investigate anyway.** Use proactive replies. With them on, Claude looks at every new post in the channel, which fits this kind of channel well. Have the alert integration include @Claude in each alert, and Claude picks up every paging alert that tags it with no teammate involved.

**The channel is a busy feed of warnings or deploy notices.** Proactive replies still work here, but add guidance. Send Claude a message that says which types of posts it should look into and which it should ignore.

**A problem builds slowly and never pages anyone.** Use a routine that compares the alerting dashboard with its state at the last check. Claude posts the same kind of investigation for anything new, and it stays quiet when nothing changed.

**The incoming on-call engineer needs context.** Schedule a routine for the handoff, for example every Monday. Claude assembles it from the week's alert threads in the channel, so the next person begins with what happened and what remains open. Put a time zone in the message that sets it up.

| Trigger | Choose |
|---|---|
| A paging alert is posted | Proactive replies |
| Posts in a noisy feed | Proactive replies plus instructions on what to ignore |
| A change on the dashboard with no page | Routine |
| A weekly change of on-call engineer | Routine |